**How do I get a new token for my tunnel connector?**

*I set up a tunnel through the Claude API and want to replace the token my connector uses. Which endpoint does that?*

Call the Rotate Tunnel Token endpoint of the Tunnels API: `POST /v1/tunnels/{tunnel_id}/rotate_token`. It rotates the connector token of the tunnel you name in the path and hands back a fresh token value in the response. The tunnel ID has the form `tnl_...`.

After the call, the old token is invalid for new connections, while connections that are already established stay up. The Tunnels API is in research preview, so the request needs the `anthropic-beta: mcp-tunnels-2026-06-22` header, and the API may change without a deprecation period.